**Q: VideoDB lists both video-clips and video-editor. What's the difference?**

One cuts material out of a video, and the other edits or assembles a video. In the VideoDB plugin for Claude, the `video-clips` skill cuts clips from a video. It handles a time range, with requests such as "cut 1:10 to 1:40" or "trim the first 30 seconds", and it also makes a highlight reel or supercut of the moments that match what the user names.

The `video-editor` skill does video editing on a timeline. It applies when the user wants to edit a video or put one together from their clips, photos and audio, with requests such as "edit this into a Reel", "merge these clips" or "add music and a title".